**Q: Nobody on our team has done the claude-tag-oncall setup yet. My understanding is that we can still ask @Claude for a handoff or a sitrep. Correct?**

Correct. The setup in question is `oncall-init`, the skill that learns how a team's oncall works and adds the team's section to the shared oncall memory. The claude-tag-oncall README lists it as the first rollout step but says the later steps also work without it. Those steps include the rotation handoff, sitreps (short situation reports during a live incident) and `incident-investigate`. If setup hasn't been done, the other skills offer it once. When the team is ready, someone can say "@Claude set up oncall" in the team's public monitoring channel.